A grant writer at a nonprofit uses a small script that calls Claude Sonnet 5.5 to draft long proposals. One draft ends in the middle of the budget narrative, and the response's `stop_reason` is `max_tokens`, meaning that the reply reached the request's output cap. She doesn't want to regenerate the whole draft just to get the ending.

On current models in the Claude API (Claude Opus 5.5, Claude Sonnet 5.5, Claude Fable 5.1 and Claude Haiku 5.5), a cut-off response is continued with a new user turn. In the Anthropic Python SDK, her next request's `messages` list ends with a user message such as:

```python
{"role": "user", "content": "Continue exactly where you left off."}
```

She should not use assistant prefill, which means ending the request with the partial reply as an assistant message. All four current models return a 400 for that.